"IA," short for intelligence augmentation, is the name Eric Davis of SK Telecom (SKT) gives to the company's approach to using Claude in customer service. It emphasizes enhancing human capabilities rather than replacing them. In Anthropic's case study, Davis said: "We recognized that our customer service agents are stressed, overwhelmed. We wanted human-in-the-loop technology to make their lives better."